**One update that sets the bucket and turns off human review**

Sending a workspace's Sealed Safety Data to your own bucket under Enterprise Frontier Safeguards (beta) takes two settings, and a single Admin API request can hold both. The first gives type `external` and the bucket's `estrg_` ID. The second switches off Anthropic Human Review, which attaching wouldn't do by itself. Check your credential's organization beforehand, since the resulting tie should be considered permanent. The Python SDK sends `POST /v1/organizations/workspaces/{workspace_id}` through `workspaces.update`:

```python
client = anthropic.Anthropic()

client.beta.organization.workspaces.update(
    "wrkspc_01JwQvzr7rXLA5AGx3HKfFUJ",
    inference_data_privacy={
        "safeguards_storage": {
            "type": "external",
            "external_storage_id": "estrg_01SDCCSbTxrXDpWc1phhtcfK",
        },
        "human_review": {"type": "disabled"},
    },
    betas=["efs-2026-10-01"],
)
```